Sofia runs an overnight job with `claude -p` in which a background subagent starts subagents of its own. She has `CLAUDE_CODE_FORK_SUBAGENT=0` in her environment, and the longest chains of delegated work are running out of time.

Two changes in Claude Code 2.1.328 explain it. With `CLAUDE_CODE_FORK_SUBAGENT=0` set, subagents in `claude -p`, the Agent SDK, desktop and VS Code now wait by default for the subagents they launch. In `claude -p` with that same setting, a background subagent together with the ones it is waiting on all count against a single 10-minute wait.

For longer chains, Sofia raises `CLAUDE_CODE_PRINT_BG_WAIT_CEILING_MS` in the job's environment.